Claims about what drove a sale, or about what a competitor did, get passed along to other people, so a made-up one travels beyond the brief. Forecast deal values in a CRM carry a different risk: they are hopes, whereas invoices are facts, and they should not be presented as revenue. Anthropic's Small Business plugin gives Claude both warnings in marketing-monday, the skill that writes the owner's weekly growth briefing.